A software architect at a logistics company is sketching a system in which several AI agents will exchange messages with suppliers by email. Her open design questions are whether the agents can simply borrow employees' accounts and whether they should share a single address.

Those questions fall within `agent-email-patterns`, one of the six components of the AgentMail plugin in the Claude marketplace. Its listing describes it as architecture patterns for AI agents that communicate over email. Among the topics it names are why agents need dedicated inboxes rather than human email accounts, the tradeoffs between infrastructure and provider options, and the one-inbox-per-agent pattern. Her first question matches the topic of dedicated inboxes versus human accounts, and her second matches one-inbox-per-agent. The plugin itself gives an agent an email address separate from the user's mailbox.